**When does the SDK notice a new token in the credentials file?**

*We keep a Linked billing customer's OAuth token in a sandbox file. Does the Anthropic SDK wait for a failure before rereading it? We run Python and Java agents.*

It also rereads ahead of expiry. The Anthropic SDK reads the credentials file again in the last 2 minutes before the token's `expires_at`, the expiry time stored in that file. Java has a shorter window: the last 30 seconds. Your Python agents therefore reread 2 minutes out, and your Java agents 30 seconds out.

Separately, a request with the earlier token gets a `401` within a few minutes of a refresh, and the client can reread the file then. Linked billing belongs to the Claude Platform OAuth beta, so behavior can change.